To get an overview of a fund or ETF in Claude, a user may want Morningstar ratings, returns, risk, holdings and fees gathered in one summary, with caveats alongside them. That is the use described for one skill in the Morningstar plugin on the claude.com marketplace. The skill for this summarizing job is named fund-summarizer.